**Comparing the side effects of the EUDR compliance plugin's tools**

The Claude marketplace listing for the EUDR compliance plugin, which deals with the EU Deforestation Regulation (EUDR), cautions that "some tools do more than read." A tool that only reads looks information up and leaves things as they were. The listing names four cases where the plugin's tools go further, and each has a different kind of consequence.

| Action or tool | Effect stated in the listing |
|---|---|
| Preparing a Due Diligence Statement | Spends credits and publishes a 7-day share link |
| Plot and farm tools | Send plot geometry to emem.dev for measurement |
| Supplier request | Creates a link that lets its holder submit data |
| Setting a farm boundary | Replaces the old boundary |

Of the four cases, preparing a statement is the one for which the listing mentions spending credits. It is also the one with two effects at once, since the 7-day share link is published as part of the same action.

The plot and farm tools send data outward. Plot geometry, meaning the shape of a farm plot, goes to emem.dev so that it can be measured.

A supplier request opens a path in the other direction, because whoever holds the resulting link can submit data.

Setting a farm boundary changes something that already exists. The new boundary takes the place of the earlier one instead of being kept alongside it.